In the Anthropic Go SDK, `client.Beta.Agents.New()` comes before `client.Beta.Sessions.New()`. It creates the agent that a Claude Managed Agents session depends on, since a session needs an agent that already exists. The returned `agent.ID` is what the session references afterward. In production this step is done once during setup, not for each request.

```go
agent, err := client.Beta.Agents.New(ctx, anthropic.BetaAgentNewParams{
    Name: "Coding Assistant",
    Model: anthropic.BetaManagedAgentsModelConfigParams{
        ID: "claude-opus-5-6",
    },
    System: anthropic.String("You are a helpful coding assistant."),
})
if err != nil {
    panic(err)
}
```